**pypdfium2**

pypdfium2 is a Python binding for PDFium, which is Chromium's PDF library. That description comes from "PDF Processing Advanced Reference", the reference file of the pdf skill in the research agent of Anthropic's claude-agent-sdk-demos repository. The reference lists its license as Apache/BSD, calls it excellent for fast PDF rendering and image generation, and says it serves as a PyMuPDF replacement. Its examples import the library under a short alias:

```python
import pypdfium2 as pdfium
```